`source` is the filter parameter of the List Skills endpoint on the Claude API. That endpoint returns Agent Skills (folders of instructions, scripts, and resources for Claude) from both origins: the pre-built Anthropic Skills and the custom Skills a developer has uploaded. Passing `source` narrows the response according to where the Skills come from.